Kenji sells phone cases and wrote what he thought was a careful request: keep the creator's photo, add the case. At the end he added one line asking for a realistic short-video-app look. The returned image had been redrawn anyway.

The avatar reference in the QuickDesign skill (quickdesign plugin, anthropics/claude-plugins-community) warns about exactly this kind of line. It lists the following phrase among its compose-style triggers, wordings that cause a new image instead of an in-place edit:

```
Photo-realistic Instagram/TikTok creator clip aesthetic
```

According to the reference, this phrase alone causes `nano-banana-2` to regenerate the image, because the model re-renders it to match its own idea of a "TikTok aesthetic". Kenji should drop the line. To describe the look, the reference offers phrases tied to the photo itself, such as "Lo-fi creator-selfie aesthetic — same as @Image1", where `@Image1` is the creator's picture.